Two choices delayed the start of the phone line agent's reply in Anthropic's November 2, 2026 latency eval on the Claude API: picking Haiku 5.5, and prefetching the claim that the agent would otherwise look up first. Each caused the first call to think before producing visible output. On Opus 5.5 at low effort with fast mode, adding prefetch moved the 90th-percentile wait from 0.65 to 0.92 seconds. Effort level and model size made little difference, and bigger result pages seemed to have little effect. The measure in question is time to first token (TTFT).